**I run several Claude Code conversations at once in the Claude Desktop app. How do I open, close and hop between them from the keyboard?**

Each conversation in the Code tab is called a session, and these macOS keys manage them:

| Keys | Result |
| - | - |
| Cmd+N | Starts a new session |
| Cmd+W | Closes the session |
| Ctrl+Tab / Ctrl+Shift+Tab | Switches between sessions |
| Cmd+Shift+] / Cmd+Shift+[ | Goes to the next or previous session |
| Cmd+Ctrl+W | Removes the focused session from split view |

On Windows and Linux, use Ctrl in place of Cmd and Ctrl+Alt in place of Cmd+Ctrl, so the split view shortcut is Ctrl+Alt+W. The Ctrl+Tab pair works unchanged on every platform.